Short conversations are not cached by the Claude Messages API, even with caching switched on. A Python SDK request to Claude Opus 5.6 can pass `cache_control={"type": "ephemeral"}` along with a few one-sentence turns and still have nothing written to or read from cache, because the prompt has not met the minimum cacheable prompt length. Caching can start once later turns carry the conversation past that threshold. Until then, the visible sign is a 0 in `cache_creation_input_tokens` and another in `cache_read_input_tokens`.